Both `workflows.max_live_threads` and `workflows.max_live_threads_per_run` share one range on a self-hosted Claude Managed Agents server: from `1` to `128` with `store.backend: memory`, and from `1` to `2000` with `store.backend: postgres`. The first, which covers all of a session's dynamic workflow runs, defaults to `128`, so on `memory` it's already at its maximum. The second covers one run and defaults to `64`, with any agents beyond that waiting, so `memory` leaves room to double it.